**Two lookups, please: who confirms what's ZDR-eligible today, and where do the HIPAA configuration requirements for Claude Enterprise live?**

For zero data retention (ZDR), the most up-to-date answer on which Claude products and features are eligible comes from your contract terms or from your Anthropic account representative. Use one of those two when you need the current status of a specific product or feature. For HIPAA, go to the Anthropic Trust Center at https://trust.anthropic.com/resources. It hosts the full HIPAA Implementation Guide, which covers Claude Enterprise and configuration requirements. That guide reaches beyond HIPAA readiness for the Claude API, the arrangement for organizations that process protected health information through supported API features.